**Four mistaken assumptions about calling the Claude API from a limited sandbox**

Developers who use Claude Managed Agents (beta, header `managed-agents-2026-04-01`) sometimes have code inside a cloud sandbox call the Claude API directly. When the sandbox has `limited` networking, the following beliefs lead to failed calls.

**"A valid key and an allowed host are enough."** They are not. The Claude API turns down some calls on the basis that they come from a `limited`-networking cloud sandbox, even with a valid key and with `api.anthropic.com` allowed. Such calls keep working once they run outside the sandbox.

**"It ran this morning, so it isn't restricted."** Before December 14, 2026, the API accepts many of the calls that the restrictions cover. A Messages API call that uses a key from a company's second Claude organization is one of them. A passing run before that date says little about the call's future, and affected calls should be moved out ahead of it.

**"Every error arrives everywhere at once."** Some errors reach sandboxes in stages. A call that succeeds from a sandbox at present might still belong on the list of calls to move.

**"Only API keys are checked, so an access token avoids the problem."** The restrictions extend past API keys. Claude API access tokens and other Claude credentials can also fail on the restricted calls. In particular, another organization's key should never be replaced with an access token, or an API key, from the organization that runs the session.

For example, a team whose sandbox script authenticates with an access token and passed its tests last week has two reasons to inspect it anyway: the token can fail on restricted calls, and the passing tests don't show that the call can stay.